**Q: I've worked in browser security for years. I assume every frontier model can escape a sandbox by now?**

Not according to Anthropic. Its cybersecurity solutions page calls Claude Mythos Preview the first model to consistently break through the sandbox protections that modern browsers and operating systems rely on, and says other frontier models still stopped at that wall when the page was written. Anthropic contrasts this with a year earlier, when the most capable AI models could spot security flaws but could not reliably exploit them. In the wrong hands, it says, models can now do so, and not just in simple software. Anthropic's conclusion is that "defenses built on last year's assumptions are already behind."